No agent means no session: that is the dependency a Java developer meets first in Claude Managed Agents (beta). The agent is the persistent object that carries the model, system prompt and tools, and a session cannot start until one exists. Work in the Anthropic Java SDK therefore begins at `client.beta().agents().create()`, whose result exposes `id()`. The later `client.beta().sessions().create` call names that agent through `.agent(agent.id())`, or the developer supplies a typed reference assembled with `BetaManagedAgentsAgentParams.builder()...build()`.